**Getting element references from the accessibility tree**

To act on a web page, an automation tool needs a way to refer to the page's elements. One method opens the URL, captures the page's accessibility tree to obtain element references, interacts with the referenced elements, and finally verifies the results. This sequence is the structured snapshot workflow of Stagehand, the browser automation plugin for Claude Code, which runs it through a command-line command called `browse`.